Adding AI features to an app is the goal that defines the audience for one of the Claude Academy courses. A developer with that goal, who intends to reach Claude through Amazon Bedrock, is the person the 8-hour course was made for. Its name is "Claude with Amazon Bedrock", and it deals with integrating and deploying Claude on AWS.